The FLOOR rule is a stop condition in the math-proof plugin's `/math-proof:siege` skill. It is checked once a round's wave of workers has ended after its one re-run. If answered plus partial on the last TOTAL line from the bookkeeping script's `answers` command, run over all the wave's stems, is smaller than the FLOOR number that the script printed with its WAVE verdict, the run stops, since something systematic is wrong and continuing would waste judge steps. Screening verdicts do not count against the floor, and the extra-query and commit waves have none.